Lena, an Owner in a manufacturer's Claude organization, has been sent a code starting with `enterprise_` by the company's Slack Org Admin. She linked one Slack workspace earlier and can't recall where codes go.

That is Claude Tag's Grid-wide pairing code, which links every workspace of a Slack Enterprise Grid that isn't already paired on its own to her Claude organization. During setup, it goes into the **Paste the pairing code** field on the setup page. After setup, as in Lena's case, she opens the **Slack** page (**Claude's access > Channels > Slack**), clicks **Connect new** under **Connected workspaces**, and pastes it into the dialog. If her paired workspace belongs to a Grid she hasn't paired, the list also has an **Enterprise Grid** row with the status **Not connected**, and **Connect** on that row opens the same dialog.